**Why is my dashboard missing the output token limit?**

*I'm building an internal page of Claude limits per workspace. It shows requests and input tokens, but output tokens never appear.*

By default, `/v1/organizations/workspaces/{workspace_id}/rate_limits` returns overrides only, so a limit inherited from the organization is left out. Add `include_inherited=true` and the Rate Limits API returns the workspace's applicable limits in one request. With the Python SDK and an Admin API key in `ANTHROPIC_API_KEY`:

```python
client = anthropic.Anthropic()

rate_limits = client.organization.workspaces.rate_limits.list(
    "wrkspc_01JwQvzr7rXLA5AGx3HKfFUJ",
    include_inherited=True,
)

for entry in rate_limits:
    for limit in entry.limits:
        print(entry.group.type, limit.type, limit.value)
```

Iterating over the result fetches further pages automatically, so no paging code is needed in Python.